**What the `thinking` field controls**

`thinking` is the Claude API field that configures thinking, the feature through which a Claude model reasons as part of producing a response. The field accepts different values, and the treatment of each value is defined separately for each model. Knowing the value alone is not enough to predict the outcome of a request. The pair that matters is the value given to `thinking` and the Claude model that receives it.